Writing the FAQ for a home-brewing assistant, Anders reaches the question a beta tester sent in: "Has anyone tested the underlying AI for safety?" His draft answer cites a forum thread and a few trial prompts of his own. He would prefer to link to what the model's maker reported.

The assistant runs on Claude Sonnet 5.5 through the Claude API, and Anthropic reports its safety evaluations of that model in a document called the system card. It is hosted on anthropic.com, not on platform.claude.com, at https://www.anthropic.com/document/claude-sonnet-5-5-system-card.

Anders can read the evaluations there and put that URL in the FAQ. The card is about Claude Sonnet 5.5 specifically, a legacy model, so the link would need revisiting if he migrates the assistant to Claude Sonnet 5.6, the current Sonnet model.